Grant writers at a community theater paste links to funders' PDF guidelines into a tool that has Claude outline them. The developer adds a step to measure each request first, and that step fails with `invalid_request_error` even though the outlining call accepts the link.

The cause is the way the document is supplied. The Claude API's token counting endpoint, which estimates a message's input tokens before it is sent, doesn't support `document` blocks with a `url` or `file` source, although the Messages API accepts both. It does support base64-encoded PDFs, under the same PDF requirements as the Messages API.

To fix the step, the tool downloads the PDF itself, encodes the bytes as base64 into `pdf_base64`, and sends this Python content block for counting:

```python
{
    "type": "document",
    "source": {
        "type": "base64",
        "media_type": "application/pdf",
        "data": pdf_base64,
    },
}
```